**Is there a way to give Claude IDE-style understanding of my Kotlin code, like jumping to a definition or seeing errors right away?**

Yes. Kotlin LSP is a plugin listed in the Claude marketplace that gives Claude real-time code intelligence for Kotlin. It works through kotlin-language-server and offers four things: instant diagnostics, go-to-definition, find references, and type info. Diagnostics are the errors detected in the code, go-to-definition locates where a symbol is declared, find references lists the places where a symbol is used, and type info reports the type of a piece of code. The plugin's marketplace listing has an "Add to Claude" button.